Three versions each of Claude Fable (5.2, 5.1 and 5), Claude Mythos (5.2, 5.1 and 5) and Claude Opus (5.6, 5.5 and 5), plus Claude Sonnet 5.6, Claude Sonnet 5.5 and Claude Haiku 5.5, form one shared list for classifier refusals. A safety classifier produces such a refusal when it declines a Messages API request. With the status Available, the list applies unchanged to Microsoft Foundry (hosted on Anthropic) and to Claude Models on Google Cloud, under either the Google managed or the Anthropic managed option.